"I've already hooked my work material up to Claude. Do I have to gather it all again to make slides?" The question comes from an operations manager at a bakery chain, who owes the owners a quarterly review and wants it to look like the company's other decks.

According to its listing in the Claude marketplace, the Pitch plugin is meant for this case. Pitch says users can "Build on-brand decks directly from Claude, pulling from the context you’ve already connected." Two things in that claim matter to him. The deck is built from within Claude, and its material comes from context that he connected earlier. He adds the plugin with the "Add to Claude" button at claude.com/marketplace/plugins/pitch and then asks for the deck in Claude.